**Some of my PDFs are base64 strings and others sit at a URL. How do I represent each one for Claude in Java?**

Both become a `DocumentBlockParam`, the Claude Java SDK's content block for documents. Only the object passed to `.source(...)` differs. Use `Base64PdfSource` with `.data(...)` for encoded content and `UrlPdfSource` with `.url(...)` for a link:

```java
import com.anthropic.models.messages.DocumentBlockParam;

DocumentBlockParam fromData = DocumentBlockParam.builder()
    .source(Base64PdfSource.builder().data(base64String).build())
    .title("My Document")  // optional
    .build();

DocumentBlockParam fromUrl = DocumentBlockParam.builder()
    .source(UrlPdfSource.builder().url("https://...").build())
    .build();
```

A title is optional, which is why the second block leaves `.title(...)` out. To send either block in a message, wrap it with `ContentBlockParam.ofDocument(...)`.